"Test tool interactions" is the Claude API practice of verifying tool use by observation instead of assumption. A developer runs various scenarios and checks that Claude uses the tools correctly in each. With `get_weather` and `search_database` on offer, the scenarios might include a request that needs only the first, one that needs only the second, one that needs both, and one that needs neither. Each run shows whether the tool choice and the inputs were right.